Several times a day, Nadia's Claude Code turns die behind her employer's proxy with an error containing `Socket is closed`. Her workaround has been to paste the same message again and hope. Her install predates v2.1.214.

The error means the connection carrying a streaming response closed before the response finished arriving. Before v2.1.214, Claude Code didn't retry this failure, so the turn simply stopped. The fix is to move to v2.1.214 or later:

```bash
claude update
```

After updating, she sends her message again. Newer versions retry the request, keep what Claude produced, or end the turn, depending on how far the response had got.

If turns keep failing behind the same proxy, Nadia should work through the checks for `Unable to connect to API`, such as `curl -I https://api.anthropic.com`, and review her proxy setup.